To deliver a work item's single-session secret to a production container on a self-hosted Claude Managed Agents server, store it in a file instead of placing the value in `ANTHROPIC_WORK_SECRET`. Restrict read access so that nobody but the container's user can open that file. As an example, send the secret in through standard input, have the container save it, and only then launch the worker. Finish by putting the file's path in `ANTHROPIC_WORK_SECRET_FILE`.